# Design note: a non-coding pipeline agent built on the Claude Code CLI

**Context.** A pipeline step calls Claude Code in print mode (`-p`) to sort incoming feedback into categories. Nobody watches the run, and the work isn't coding.

**Decision 1: replace the system prompt.** Claude Code's replacement flags, `--system-prompt` and `--system-prompt-file`, are intended for cases where the surface, identity, or permission model differs from Claude Code's own, and an unattended non-coding agent is one. The consequence is that the whole default prompt disappears, with its tool guidance and safety instructions. Our prompt file has to supply whatever the task still needs.

**Decision 2: separate stable text from per-run text.** The instructions are identical on every run, while the context changes. A line containing only `__SYSTEM_PROMPT_DYNAMIC_BOUNDARY__` goes between them, and the text above it gets its own cache breakpoint for prompt caching:

```text
You sort feedback into bug, request, or praise.
Reply with the category and one sentence of reasoning.
__SYSTEM_PROMPT_DYNAMIC_BOUNDARY__
This run covers the mobile release.
```

The marker requires Claude Code v2.1.275 or later, and some setups need v2.1.334 or later.

**Decision 3: remove tools.** The step reads piped text and needs nothing else. `--tools` restricts built-in tools for a session running on the machine that starts it: `""` disables all of them, `"default"` selects the default set, and names such as `"Bash,Edit,Read"` select specific ones, with `EndConversation` staying while any other tool remains. Because the flag has no effect on tools from MCP servers, those are denied separately.

```bash
cat feedback.txt | claude -p --system-prompt-file ./custom-prompt.txt \
  --tools "" --disallowedTools "mcp__*" "Categorize this feedback"
```